An agent that sends the Claude API more tokens than needed, repeats an identical prompt prefix, and resends the whole conversation on each call has several ways to get faster. Trimming what goes into each request comes first. Prompt caching then avoids processing the repeated prefix again, and the cache can be pre-warmed. Message threads remove the need to send the conversation over again. The Claude Cookbook's latency optimization notebook groups these four steps under one lever, which it calls input token management.